**Q: Getting "Another meeting running" from the Zoom Meeting SDK for Web when moving a user to a second meeting. I take it the first meeting has to be left explicitly before the join?**

That's right. According to the troubleshooting guide in the Zoom plugin from Anthropic's knowledge-work-plugins repository, "Another meeting running" (Error 3005) blocks the join because the user is already in another SDK meeting instance. Call `ZoomMtg.leaveMeeting({})` to leave the current meeting, and join the new meeting after that:

```javascript
// Leave current meeting first
ZoomMtg.leaveMeeting({});
// Then join new meeting
```